Concrete specs and up-front proposals are the two approaches that reliably pull Claude Sonnet 5 away from its default visual style on frontend work. The first gives the model an explicit alternative design, which it follows precisely. The second has it propose options before building anything. Generic feedback is weaker: phrases like "don't use that color" or "make it clean and minimal" tend to move the model onto a different fixed palette without producing variety.